**Decision guide: choosing a Claude product and an individual plan for lab work**

Anthropic's Claude for Life Science Teams page describes several products by the work they do. The questions below match a task to Anthropic's description.

**Is the task scientific analysis?** Look at Claude Science, which is designed for scientific discovery across research, publication and analysis. Anthropic compares its way of working to a skilled biologist who runs the analysis and traces every step. For genomic data it uses validated bioinformatics pipelines, and Claude connects to 10x Genomics and Benchling. The resulting reports are annotated and reproducible, and they can go to cross-functional teams without complex code.

**Is the task repetitive?** Claude Cowork is presented for routine lab workflows and data processing. Data entry and file management are Anthropic's two examples of what it handles so that scientists can focus on discovery.

**Does the work live in Microsoft applications?** Claude for Microsoft 365 covers a clinical study in Word, trial data in Excel, research presentations in PowerPoint and team coordination in Outlook. Anthropic says Claude carries context across them.

**Pro or Max?** Pro lists life sciences plugins and skills, research, Claude Code, life sciences guides and docs, and file creation for docs, slides, spreadsheets and PDFs. Max includes all of that and suits heavier use, since it adds 5x Pro usage every 5 hours and every week, higher output limits for all tasks and early access to advanced Claude features. Usage limits apply to both, and Anthropic may change prices and plans at its discretion.